The Zoom plugin's "iOS Common Issues" guide, in Anthropic's knowledge-work-plugins repository, gives three checks for a Zoom Meeting SDK join or start call on iOS that fails with a generic error. First, validate the signature's expiry and its role. Second, confirm the mapping between meeting number and passcode. Third, for the host flow, confirm that it has a valid `ZAK`.